Two different situations can produce the same label when you read a local session transcript through the Compliance API's Retrieve local session messages endpoint. Either the content was never captured for compliance retrieval, or the storage layer's access policies are withholding it. Both appear as an empty message with `provenance.type` of `content_unavailable` and the reason `not_captured`, so that reason cannot show that nothing was stored. While the turn is still recent, withheld content can read `not_yet_available` instead.